Noor maintains a Windows desktop app for a language school, built on the Zoom Windows Meeting SDK. She wants a preferences screen where tutors adjust sound, camera, recording and screen-sharing options, and she needs to know where those options live.

The singleton hierarchy guide in the partner-built Zoom plugin, part of Anthropic's knowledge-work-plugins repository, points her to `ISettingService`. The SDK follows a service locator pattern: a developer does not construct objects but navigates from a root service to the feature. For settings, that root is `ISettingService`, with one getter per area:

```
Audio settings      ISettingService → GetAudioSettings()
Video settings      ISettingService → GetVideoSettings()
Recording settings  ISettingService → GetRecordingSettings()
Share settings      ISettingService → GetShareSettings()
```

These paths are separate from meeting features such as muting, which start at `IMeetingService` and go through `GetMeetingAudioController()`. Noor builds each tab of her screen on the matching `ISettingService` getter.